A student radio producer has a page of scribbled notes holding a band name, a song title and the name of an outdoor event, and he wants to find each one in a music database from inside Claude. The Viberate music data plugin, listed in the Claude marketplace on claude.com, has three search tools that line up with these three kinds of item:

- `search_artists`
- `search_festivals`
- `search_tracks`

Going by their names, the band belongs with `search_artists`, the event with `search_festivals` and the song with `search_tracks`. These are the only tools on the plugin's list whose names begin with `search_`. The rest begin with `get_`, such as `get_artist_details`, or deal with the subscription.